**I'm drafting our runbook for a service that uses a Claude API beta. What links belong in it?**

*Specifically one for "did something change upstream?" and one for "who do we escalate to when live traffic is failing?"*

Two destinations cover those cases. For upstream changes, use the Claude Platform release notes, where updates to beta features are published. For trouble in production, contact support at https://support.claude.com/.

Reading the release notes regularly is worthwhile because features enabled through the `anthropic-beta` header or the SDK's `betas` parameter are experimental. They may have breaking changes with notice, be deprecated or removed, carry different rate limits or pricing, and be unavailable in some regions.